A grant-writing tool has Claude run a final check on its work. The developer notices a gap in her instructions: they describe the check but say nothing about what to do when it finds a problem.

In Agent Skills, which are instruction folders with a main `SKILL.md` file, a workflow can end with a verification step that sends Claude back to a named earlier step on failure. One sentence is enough. A research synthesis workflow returns to Step 3, cross-referencing claims:

```markdown
**Step 5: Verify citations**

Check that every claim references the correct source document. If citations are incomplete, return to Step 3.
```

A PDF form filling workflow returns to Step 2, the field mapping, where values are added to `fields.json`:

```markdown
**Step 5: Verify output**

Run: `python scripts/verify_output.py output.pdf`

If verification fails, return to Step 2.
```

Her tool could use the first for proposal summaries and the second for application forms.